Defining a credential variable without giving it a value has the same effect as leaving it out, in both the Anthropic C# SDK v13 and the Java SDK v3. Java v2 behaved otherwise, since `fromEnv()` took the empty value as the Claude API key or token. The affected variables are `ANTHROPIC_API_KEY` and `ANTHROPIC_AUTH_TOKEN`. For Java v3's `fromEnv()`, the rule extends to two system properties that are regarded as part of the environment, `anthropic.apiKey` and `anthropic.authToken`.